**I assumed the Compliance API's effective settings call lists every setting that exists. Some are missing from my response. Is that a bug?**

No, the list is deliberately partial. `GET /v1/compliance/organizations/{organization_id}/settings` in Anthropic's Compliance API omits settings that the organization's administrators cannot change. Examples are settings controlled by Anthropic policy and settings that aren't available to the organization.

The exception is the group of settings that report a compliance arrangement with Anthropic, such as the HIPAA compliance setting, which is always included. Some others in this group are reported only for Claude Console or only for Claude Enterprise organizations. Each one says whether the arrangement is in place at the organization level. A retention setting on an individual workspace is not reflected in these values.